**How to add web search to Claude Desktop on Amazon Bedrock**

Amazon Bedrock doesn't provide Web Search natively for Claude Desktop on third-party (3P). The bundled `websearch` server fills the gap, because it runs searches in the desktop app and works on every inference provider.

1. **Pick a vendor.** The hosted vendors `brave`, `tavily` and `exa` need the least setup. These steps use Tavily.

2. **Write a headers helper.** This is an executable that prints the auth header to stdout as a flat JSON object. For Tavily the output is `{"Authorization": "Bearer <key>"}`. Keep the key out of the entry's `headers` object, which is meant for values that aren't secret.

3. **Add the entry.** The helper path shown is for macOS and Linux.

```json
{
  "managedMcpServers": [
    {
      "name": "Web search",
      "server": "websearch",
      "provider": "tavily",
      "headersHelper": "/opt/org/bin/tavily-headers",
      "toolPolicy": { "web_search": "allow" }
    }
  ]
}
```

The in-app configuration window offers the same setup: under **Connectors**, add a **Web search** server, choose the search provider and supply the key through a headers helper script.

4. **Open the firewall and proxy.** Allow `api.tavily.com`. Brave would need `api.search.brave.com` (plus `imgs.search.brave.com` for image search) and Exa would need `api.exa.ai`. The **Egress** section of the configuration window lists the hosts.

5. **Limit what the key exposes.** A helper that returns one shared key puts that key on every device, where a local user can extract it. Take it from a vendor account or team reserved for Claude Desktop, so that exposure is limited to billing abuse on that key. In regulated environments, set spend caps and rotate the key on a schedule, or have the helper fetch a per-user key. Tavily and Exa support per-user or per-team keys.